On the hero banner of a meditation app's website, the AI sign-up control should be half again as large. The developer began overriding height, padding and icon dimensions one at a time, and the proportions drifted.

A Claude button, from the prerelease Claude Platform OAuth beta, is resized through one line of its CSS. Of these two declarations, only the second is edited; the size inside `font` is left alone:

```css
font: 500 0.875rem/1.4286 ui-sans-serif, system-ui, -apple-system, "Segoe UI",
  Roboto, "Helvetica Neue", Arial, sans-serif;
font-size: 0.875rem;
```

Height, padding, corner radius, logo and gap are written as `calc(Nem / 14)`, where N is the pixel size when the text is 14 pixels, so they follow the font size together. Multiplying `font-size` by 1.5 multiplies each of them by 1.5. The 1-pixel border and the focus outline don't scale.